**Worked example: from a vague request to a finished spreadsheet in Claude**

A user with code execution and file creation enabled in the Claude app wants to track spending. The feature runs code inside the conversation to generate files from natural-language prompts, so no specialized software skills are needed.

The user starts simply: "Create an Excel spreadsheet to track monthly expenses." Claude generates an .xlsx file, which the user downloads directly from the conversation. Opening with an easy task like this is a good way to get familiar with the feature before attempting complex workflows.

On review, the layout isn't quite what the user had in mind, because the request said nothing about structure, content or formatting. The follow-up is specific: "Use one row per expense with columns for date, category and amount, add a monthly total with a working formula, and make the header row bold." Outputs may need this kind of review and refinement before they meet exact requirements. Satisfied with the revision, the user saves it directly to Google Drive.

The same describe, review and refine pattern applies to larger jobs. The user could ask for an Excel financial model with working formulas, an advanced analysis of uploaded data, or a report with charts and visualizations. A message such as "Convert this document into a PowerPoint presentation" generates slides from existing material. Besides Excel spreadsheets (.xlsx), Claude can create PowerPoint presentations (.pptx), Word documents (.docx) and PDF files, and each can be downloaded or saved to Google Drive.